**Q: I heard Claude got some kind of usage summary feature. What is it, and when was it announced?**

The feature is called Reflect, and the Claude changelog announced it on July 9, 2026, marked as a beta. Reflect is a monthly recap of how a person uses Claude, showing their topics, busiest day, and working patterns. The same changelog entry, titled "See a monthly recap of how you use Claude," also announced that users can now set break reminders and quiet hours. The entry lists Claude as the product and Individual as the account type.